**Q: Local config file only. How do I switch on Claude Code's sandbox with no hosts allowed?**

In the local configuration file of Claude Desktop on third-party (3P), set the egress allowlist to an empty list:

```json
"allowedEgressHosts": []
```

Before Claude Desktop 19.28495.0, use the earlier key name, because those versions ignore the newer one:

```json
"coworkEgressAllowedHosts": []
```

Shell commands that run in the sandbox during Code sessions then reach no host. The empty list doesn't limit them where the sandbox doesn't run, such as on Windows. The device's user can also edit the file and change the setting. To prevent that, deliver the configuration from a managed source, such as an MDM profile for Claude Desktop.